**The group is called "File Uploads", so I assume it has nothing to say about my MCP tool that needs to send back a huge export file. Right?**

Not quite. Downloads are part of the Model Context Protocol (MCP) File Uploads Working Group's scope as a secondary goal. The group covers how a tool returns a file in two situations: when the file is too large to fit in a JSON-RPC message, and when fetching it requires authorization. A very large export falls under the first case. Keep the ordering in mind, though: upload work, meaning how tools and elicitation requests declare and receive files from users, takes priority over the download work.